A program manager is charting how Claude spread across her company's Slack channels and asks for the date each channel was set up. She also wants to know whether that date could shift when someone edits a setting.

The `anthropic_beta_claude_tag_slack_channels` data source in the Anthropic Terraform provider returns a read-only String, `created_at`, for each Claude Tag channel. It is the time the channel was set up, by whichever route, so the way the setup was done makes no difference.

```hcl
data "anthropic_beta_claude_tag_slack_channels" "all" {
  slack_workspace_id = "T0123ABCD"
}

output "set_up_times" {
  value = [for c in data.anthropic_beta_claude_tag_slack_channels.all.items : c.created_at]
}
```

`created_at` does not change for as long as the channel's `id` does not. That `id` starts with `slch_`; a channel removed and set up again has a new one, and a channel that is not configured can get a new one.